# Design note: picking a minimum Claude Code version for an Amazon Bedrock rollout

**Question.** Which Claude Code version should a team on Amazon Bedrock require, given a TLS-inspecting proxy and subagents that run in auto mode?

**Certificate thresholds.** Two releases changed which certificates the AWS-side requests trust.

- Until v2.1.260, model discovery, token counting, the STS and SSO calls that resolve credentials, and the setup wizard's checks used the CA certificate configuration only when routed through a configured proxy. Direct connections trusted just the runtime's default certificate store.
- Until v2.1.261, one gap remained. Choosing **Use credentials already in my environment** in the Bedrock setup wizard triggered a credential lookup for the model checks that still relied on the default store alone.

With a proxy root certificate installed only in the OS store, affected requests failed with `unable to get local issuer certificate` or the wizard listed models as `unreachable`, even though inference requests went through. Version v2.1.261 or later resolves this.

**Auto mode thresholds.** In auto mode, Claude Code by default asks Amazon Bedrock to check Claude's actions before they run. For subagents, coverage depends on the model:

- Haiku 4.5 and Opus 4.5 subagents get the checks only on v2.1.341 or later.
- Sonnet 4.5, Opus 4.1 and older models are not checked. The remedy there is a model change: set the subagent's `model` field to the full ID of a newer model, such as Sonnet 5.

**Decision.** Require v2.1.341 if checked subagents run on Haiku 4.5 or Opus 4.5, since it is also past both certificate fixes. A team concerned only with the proxy needs v2.1.261.